**Multiagent capabilities in the `anthropic_beta_agent` data source**

The Anthropic Terraform provider, which is in public beta and may introduce breaking changes, manages an Anthropic organization and its Claude Managed Agents resources as code. Its `anthropic_beta_agent` data source retrieves a Managed Agents agent by `agent_id`. Among the read-only results is `multiagent`, the multiagent orchestration configuration, which is null when the agent is single-threaded.

One of the two blocks inside `multiagent` is `multiagent_20261001`. It describes three capabilities, each through a read-only attribute. The `advisor` attribute tells whether the session's primary thread can consult an advisor model. The `subagents` attribute tells whether the agent can spawn session threads. The `workflows` attribute tells whether the agent can start workflow runs.

Although each of these answers a yes-or-no question, none is a boolean. Every one of the three is made of two nested attribute blocks, `disabled` and `enabled`. The `disabled` blocks have no attributes, so any further detail sits under `enabled`. The advisor is the simplest case: `multiagent.multiagent_20261001.advisor.enabled` holds exactly one read-only attribute, `model`, a String that gives the advisor model id.

The same two-block pattern returns one level deeper. Both `subagents.enabled` and `workflows.enabled` contain an attribute called `inline_agents`, which concerns agents that are defined on the spot and are not saved. In both places `inline_agents` consists of a `disabled` block and an `enabled` block, and here neither block has any attributes.